Code w/ Claude 2026 Tokyo ran its sessions primarily in English. Some sessions were presented in Japanese, and the agenda marked those; "The last mile is the spec" and "How to integrate Claude into your daily life" were among them. Live simultaneous interpretation was available in both directions throughout the event. Office hours were held in English.